`model.inference_geo` is an agent setting in Claude Managed Agents with a billing effect. Once it is pinned to `"us"`, the tokens consumed by sessions running that agent cost 1.1x the standard rates. For Claude Opus 5.6, that turns $4 per million input tokens into $4.40, and $20 per million output tokens into $22. The factor is the data residency multiplier, identical to the one charged for US-only inference on the Messages API. Sessions on Amazon Bedrock are billed by AWS under other rates.